Prompt caching on the Claude API shortens the wait that comes from reading a long prompt again on every call. It depends on ordering: static content goes first, because anything dynamic placed above the cache breakpoint (the point that closes the cached part of the prompt) is read cold, without the cache's help. Prompt length decides how visible the benefit is. On a short prompt the gain in seconds can be too small to see, even where the cost saving from caching is large.